**Q: We operate a Claude Code self-hosted runner. Is 2.1.340 a safe drop-in update?**

No, it includes a change marked as breaking. From Claude Code 2.1.340, sessions on the self-hosted runner use the cloud provider and the sign-in command found in `managed-settings.json`, and that usage goes on your cloud bill as the operator. Before you update, open the file and delete any cloud provider or sign-in command there that you don't want used.

A second change affects debugging. The orchestrator now deletes the files it wrote to `--debug-dir` when it exits, so those files are gone once it has stopped.